**Q: What do I get out of trade-study-report?**

The trade-study-report skill in the Claude for Manufacturing plugin produces four outputs. The first is the scored comparison table, which weights and ranks the design options against the criteria. The second is the sensitivity analysis, which gives the flip points where the winner changes, the most decision-sensitive criterion, and the regime-by-regime winners under different weightings. The third is the decision memo, which carries the recommendation and its reasoning. The fourth is the constraint compliance summary, which lists disqualified options separately from the ranked ones, each with the requirement it violated.